**Option names for the TypeScript drain**

*`block_ms`, `auto_stop`, `work_secret`: what are these called in the TypeScript SDK? I'm waking a Claude Managed Agents self-hosted worker from a webhook.*

They become camelCase, and non-blocking polling is `blockMs: null`. After verifying a `session.status_run_started` delivery, acknowledge it and run the drain as a detached promise, since a session run outlives the webhook delivery timeout. The poller claims items from the work queue until it is empty:

```typescript
client.beta.environments.work.poller({
  environmentId,
  environmentKey,
  blockMs: null,
  reclaimOlderThanMs: 2000,
  drain: true,
  autoStop: false
})
```

Each claimed `work` item then goes to the handler:

```typescript
client.beta.environments.work.worker({workdir}).handleItem({
  workId,
  environmentId,
  sessionId,
  environmentKey,
  workSecret: work.secret
})
```

Keep the process running until the promise settles, and always include `workSecret`, or sessions with memory stores fail at claim time.